# Decision guide: retry, wait, clear, or contact Anthropic

Use this guide when the Security posture page in claude.ai refuses to save an attestation (a value saved on a control) and shows a message about its comment. There are two such messages. One says that the page no longer shows a comment for your organization. The other says that a comment couldn't be loaded.

**Should you reload and retry?**
For a comment that couldn't be loaded, yes. For a comment your organization cannot see, no. A reload leaves that refusal in place, and it can apply to all members who can attest, Owners included. In some cases a repeated save is accepted, and it can then delete the hidden comment without showing it to anyone first.

**Will the end date settle it?**
No. A refused renewal leaves any end date where it was, and the attestation ends on that date. The refusal continues afterward. Anthropic keeps storing the attestation and its comment.

**Should you clear the attestation?**
For the hidden comment, clearing ends the refusal at two costs: the comment is deleted irreversibly, and an attestation still in effect ends. Contact the account team before considering it. For the comment that couldn't be loaded, do not clear. The message might remain on every attestation, and any comment on the cleared attestation is deleted.

**When do you contact your Anthropic account team?**
Do it first for the hidden comment. For the loading message, do it when the message survives a reload, and continue to leave the attestation uncleared. Checking whether another member who can attest gets the same message helps tell the possible causes apart.